**Where a cut-off block goes in a Ruby beta stream**

A response may end partway through a content block when `resumption` is enabled and the `resumption-2026-10-08` beta is used with `client.beta.messages.stream` in the Anthropic Ruby SDK. Looking for that block in the accumulated message's `content` finds nothing, because it is stored in `incomplete_content`. During iteration, the same block appears as an `incomplete_*` type like `incomplete_tool_use` in `event.content_block`, on a `ContentBlockStopEvent` whose `incomplete` value is `true`.

```ruby
# stream comes from client.beta.messages.stream
message = stream.accumulated_message
message.incomplete_content  # holds the cut-off block
```